**Accidental switches to agent view after an undo in Claude Code**

Undoing text until the prompt was empty and then tapping the left arrow sent vim users straight to agent view in Claude Code releases before v2.1.221. A confirmation already guarded `←` after a deletion that emptied the prompt or after browsing prompt history, and v2.1.221 extended it to this case, so a second `←` was required. The case covered was the `u` undo command in vim editor mode. Agent view, also opened with `claude agents`, remains a research preview whose shortcuts may change.